# Worked Example: Archiving an Agent's Memory Store on Google Cloud (Anthropic Managed)

A developer reaches the Claude API through Google Cloud (Anthropic managed). For a code migration, her agent kept notes in a memory store. In the Claude API, a `memory_store` is a named, workspace-scoped container for agent memories. She had attached the store to the agent's sessions via `resources[]`, so it was mounted as a directory where the agent could read earlier notes and write new ones.

With the migration finished, she decides to archive the store through the beta archive endpoint. She double-checks the value of `MEMORY_STORE_ID` first, since the operation can't be undone.

On this platform the URL carries the project and the workspace, with `global` as the location, and the API path follows `/invoke`. The bearer token comes from gcloud:

```bash
curl https://claude.googleapis.com/v1/projects/$ANTHROPIC_GOOGLE_CLOUD_PROJECT/locations/global/workspaces/$ANTHROPIC_GOOGLE_CLOUD_WORKSPACE_ID/invoke/v1/memory_stores/$MEMORY_STORE_ID/archive \
    -X POST \
    -H 'Content-Length: 0' \
    -H 'anthropic-version: 2026-10-21' \
    -H 'anthropic-beta: agent-memory-2026-07-22' \
    -H "Authorization: Bearer $(gcloud auth application-default print-access-token)"
```

The call returns the store as a `BetaManagedAgentsMemoryStore` object. Anthropic's sample 200 response for this endpoint shows the following fields:

- `id`, `name` and `description`
- `type`, with the value `"memory_store"`
- `metadata`, a set of key-value pairs whose values are strings
- `created_at`, `updated_at` and `archived_at`, shown as timestamps such as `2019-12-27T18:11:19.117Z`

She compares the returned `id` and `name` with the store she meant to archive, then records the `archived_at` value in the migration's closing notes.